On a job site with only his phone at hand, Ruben, an electrician, tries to sign in to Claude Mobile and reads "Update the app to sign in to this account." He recently turned on texted sign-in codes from his laptop.

The message points to an outdated app. An account with two-step verification by text message, where a six-digit code is texted at each sign-in with email, Google, or Apple, needs a recent enough version of Claude Mobile:

- Claude for iOS: version 1.261023 or later
- Claude for Android: version 1.261030 or later

Ruben should update the app and then try signing in again. The same step applies if he simply can't sign in to Claude Mobile without seeing that message. After the update, he enters the texted code on the "Confirm it's you" screen and clicks "Continue."